**I've been looking at `workspaces.members` in the Anthropic Python SDK. Is there something dedicated to adding service accounts to a workspace and listing them?**

There is: `client.organization.workspaces.service_accounts`. Its `add(workspace_id, **params)` method adds a service account to the workspace with POST /v1/organizations/workspaces/{workspace_id}/service_accounts and returns a `ServiceAccountWorkspaceMember`. Its `list(workspace_id, **params)` method sends a GET to the same path and returns `SyncPageCursor[ServiceAccountWorkspaceMember]`.

```python
# client is an Anthropic Python SDK client; params holds the request parameters
added = client.organization.workspaces.service_accounts.add(workspace_id, **params)
accounts = client.organization.workspaces.service_accounts.list(workspace_id)
```

One detail matters if you annotate types. This list is a `SyncPageCursor`, whereas `client.organization.workspaces.members.list` returns `SyncPage[WorkspaceMember]`.